**`validate-write.sh` and its weaknesses**

`validate-write.sh` is the command hook script that the plugin-dev hook migration guide for Claude Code plugins uses as its "before" example for Write validation. It denies paths containing `..` and paths starting with `/etc/` or `/sys/`:

```bash
if [[ "$file_path" == "/etc/"* ]] || [[ "$file_path" == "/sys/"* ]]; then
  echo '{"decision": "deny", "reason": "System file"}' >&2
  exit 2
fi
```

The guide names four problems: the path patterns are hard-coded, the script doesn't understand symlinks, it misses edge cases such as `/etc` versus `/etc/`, and it gives no consideration to file content.